**Can my coworkers use a skill I made in Claude, or is it stuck on my account?**

On Claude Team and Enterprise plans you can share it. A skill is a saved set of instructions for one task, and on those plans you can pass it to other people. An HR lead who built `/first-week-plan` for drafting new-hire plans could share it with their People partners, for example. There is one exception: sharing isn't available if skill sharing has been turned off for your organization. The people you share with need to turn the skill on before they use it.